`dispatcher.retentionDays` and `CMA_SANDBOX_WORKSPACE_KEEP` are the two platform-specific settings for idle cleanup, the deletion of long-idle sessions' `/workspace` files in self-hosted Claude Managed Agents. Kubernetes deployments set the first in the sandbox values files. Docker Compose deployments set the second in `.env`. To restore the limit after a rollback, edit the files that belong to the release now running and enter the value that you wrote down earlier. Copy the session files you want beforehand, since sessions past the limit can lose them within minutes.